Tomás handles purchasing for a logistics company. A colleague has suggested looking for a software contractor from inside Claude, and Tomás wants to know what actions are on offer: only browsing, or contacting firms and asking for prices as well.

The Clutch.co listing in the Claude marketplace, which covers discovery of agencies and consultants, names five tools:

```
get_service_provider_reviews
recommend_service_providers
send_message_to_provider
get_provider_info
instant_vendor_quotes
```

Going by the names, three of them concern research: `recommend_service_providers`, `get_provider_info`, and `get_service_provider_reviews`. The other two bear on his question about going further. The name `send_message_to_provider` points to contacting a firm, and `instant_vendor_quotes` points to prices, which fits Clutch's tagline about finding agencies, getting quotes, and hiring a company. Tomás can select "Add to Claude" on the Clutch.co listing to add Clutch.